Suppose an agent built on Claude Haiku 3.5 or Claude Haiku 3 both runs Python and edits text. Bringing it to Claude Haiku 5.5 involves checking the dated versions in its `tools`. For running code, Claude Haiku 5.5 accepts `code_execution_20250825` and anything later, so the Python-only `code_execution_20250522` has to be replaced. For editing, the target is `text_editor_20250728`, whose tool name is `str_replace_based_edit_tool`. These are the code execution tool and the text editor tool upgrades.